**Filesystem-level protection that backfires**

Enforcing immutability at the filesystem looks like a natural way to stop shell commands from altering a read-only memory store's files. On a self-hosted environment for Claude Managed Agents (beta), one form of it breaks the session. The worker expects the store's path under `/mnt/memory/` to be vacant so it can create the directory itself, and it fails the work item when something occupies that path. A mount puts a directory exactly there. The technique to avoid is mounting a read-only volume at the store's path.